An art-auction house reviews its past message batches with a script that prints a progress line after each group of results. Looping over individual items hides where one group ends and the next begins, so the developer needs to advance in steps.

In the Anthropic TypeScript SDK, awaiting a list method returns a page object whose items are in `data`. Two convenience methods support manual pagination: `hasNextPage()` tells whether another page exists, and `getNextPage()` fetches it.

```typescript
let page = await client.messages.batches.list({ limit: 20 });
console.log(page.data.length);

while (page.hasNextPage()) {
  page = await page.getNextPage();
  console.log(page.data.length);
}
```

The variable is declared with `let` because each pass replaces it. The first page is handled before the loop, since the loop body begins by moving on. Code that doesn't care about page boundaries can use `for await ... of` instead.